**The billing gap during a relink**

The billing gap is the period in which a Linked billing connection can't bill the customer while you relink them, in the Claude Platform OAuth beta. It arises for connections that have a refresh token, since those must be unlinked before a new approval. The gap opens at the unlink and closes when your new code exchange succeeds. Before starting, agree on a time with someone in the customer's organization who holds the Admin or Billing role.